An ecologist who manages a small field team spends his mornings jumping between separate programs and libraries, and later struggles to show a co-author how a given result was produced. He wants one place to work, with outputs that someone else can check. Claude Science, Anthropic's app for research work that entered beta on June 30, 2026, addresses both complaints as Anthropic describes it. It integrates the tools and packages that researchers use most, which speaks to the switching. It produces auditable artifacts, meaning outputs that can be reviewed afterward, which speaks to the co-author's question. Anthropic also says the app gives flexible access to computing resources, a third property that matters once his analyses grow larger.